A freight brokerage wants its quote-sorting agent to call an MCP server without a stored secret, and wants its identity provider to decide which agents get access. The developer asks what is available and how to turn it on.

Workload authorization grants fit the first goal. They let an agent authenticate as itself, and they are offered through Managed Agents on the Claude API, in beta on every model. The organization must request access, and requests carry the beta header `managed-agents-2026-04-01`. In cURL, the header looks like this:

```bash
-H "anthropic-beta: managed-agents-2026-04-01"
```

Controlling agent access with an identity provider is in beta as well. To get integration details, the developer names the provider in the access request, submitted at https://claude.com/form/workload-authorization-grants. The MCP server itself must support these grants, which its documentation can confirm.